`injected_credential_id` is an optional field of the `ccr_agent_proxy_rule_created` activity, which the Claude Compliance API returns from `GET /v1/compliance/activities`. An agent proxy rule decides what happens to a session's outbound requests that match it, and this field identifies the managed credential that the new rule adds to the requests it allows. The value is an ID such as "apc_01HX...". Its type is string or null, and it is unset when the rule adds no credential.